**I set `TASK_MAX_OUTPUT_LENGTH` ages ago. Am I right that it does nothing in Claude Code anymore?**

You're right, from version 2.1.277 on. That release of Claude Code removed the TaskOutput tool, which was already deprecated. With it gone, `TASK_MAX_OUTPUT_LENGTH` no longer has any effect, and neither does the `taskOutputMaxChars` setting. Background task output is still reachable: Claude now opens a background task's output file using the Read tool. If either option remains in your configuration, changing its value will not alter anything in 2.1.277 or later.